**Meeting minutes: go or no-go for a Linked billing pilot**

*Topic: Linked billing, which bills our Claude API requests to a customer's Claude organization. It is in beta on the Claude API.*

**1. Status.** Ines noted that the flow belongs to Claude Platform OAuth, which Anthropic offers as a Beta Service. The software is prerelease and might not be suitable for production use, and endpoints, parameters and behavior can change while the beta lasts. Our agreement with Anthropic (the Commercial Terms of Service is one example) and the Service Specific Terms apply.

**2. Models.** Tom read the supported list into the record: claude-haiku-4-5-20251001, claude-haiku-5-5, claude-sonnet-4-6, claude-sonnet-5, claude-sonnet-5-5, claude-sonnet-5-6, claude-opus-4-5-20251101, claude-opus-4-6, claude-opus-4-7, claude-opus-4-8, claude-opus-5, claude-opus-5-5, claude-opus-5-6, claude-mythos-preview, claude-mythos-5, claude-mythos-5-1, claude-mythos-5-2, claude-fable-5, claude-fable-5-1 and claude-fable-5-2. Our product uses claude-sonnet-5-5, which is covered.

**3. Header.** Ravi asked whether all traffic needs `user-profiles-billing-2026-10-01`. It doesn't. The beta header is required on requests that send `billing_policy` and on no others.

**4. First link.** Sales proposed starting with a friendly customer. The group chose a test customer instead: our own second Claude organization, so that we can check which organization pays. It qualifies because it pays Anthropic directly by invoice. Credit that can pay for these requests would also qualify.

**5. Approver.** The approver needs the Admin or Billing role in that second organization, and Mei holds Billing. Because the app isn't live, linking is limited to people on its **Test users** list.

**Actions.** Ravi adds Mei's Claude email address to **Test users**. Mei approves the link. Tom reports which organization paid.